A legal technologist wants alerts from a regional regulator that does not appear on any prepared list, and the regulator's homepage shows no subscribe button. The Regulatory Source Catalog for the reg-feed-watcher skill, in Anthropic's claude-for-legal regulatory-legal plugin, describes how to begin adding a source it does not cover. The first step is to find a feed URL, either by trying the paths `/rss`, `/feed` or `/news.rss` on the site or by viewing the page source and searching for this tag:

```html
<link rel="alternate" type="application/rss+xml">
```

The second step is to validate the candidate URL by confirming that it returns XML or JSON, either in a browser or with `curl`. Only after those two checks does the technologist move on to recording the feed in the user's regulatory-legal CLAUDE.md.